**Test plan: edge cases for a client that sends `diagnostics` to Claude**

**Scope.** The client under test calls `/v1/messages` and enables cache diagnostics by including a `diagnostics` object, whose `previous_message_id` names the response to compare against. The Messages API supports this for all models, both on the Claude API and on Claude Models on Google Cloud (Anthropic managed), so the plan applies to either platform.

**Guiding rule.** Diagnostics is best-effort. It does not hold up a request and does not make one fail, so in every case below the client must still process the response content.

**Case 1: comparison unfinished.** Feed the client a response containing `{"cache_miss_reason": null}`. This shape appears when the comparison was still running. The client should handle it without raising an error.

**Case 2: no diagnostic information.** Feed it a `cache_miss_reason` of type `unavailable`. The client should log the type and continue.

**Case 3: very long history.** Simulate a very long conversation whose only change is deep in the message list. The API might answer `unavailable` here and give no exact location, so the test must not require `messages_changed`.

**Case 4: stale ID.** The fingerprint that the API stores for each opted-in request (hashes and token-count estimates) expires after a short period, and an ID whose fingerprint is gone yields `previous_message_not_found`. Tests that expect a real comparison should send their two requests close together.

**Case 5: wrong workspace.** Supply an ID from a request that ran in a different workspace or organization. The expected type is `previous_message_not_found`, because comparisons do not cross either boundary.